A new platform engineer at a food delivery startup inherits a desktop assistant configured through Microsoft. He assumes the model answers from Azure machines, since the endpoint was created in a Microsoft product, and writes that in his handover notes.

He should first check the hosting option. The setup is Claude Desktop on third-party (3P) mode, which routes model inference through a configured provider, here Microsoft Foundry. Foundry offers Claude models as Hosted on Azure or Hosted on Anthropic, chosen when the model deployment is configured. His predecessor picked Hosted on Anthropic, and deployments with that option send prompts and completions to Anthropic's own infrastructure for inference. His note would describe only the other option, which runs inference in an Anthropic-operated service on Azure infrastructure. Under both, Anthropic handles conversation data as an independent processor for Microsoft.